An architecture firm's agent is halfway through renaming drawing files when a project lead realizes it was pointed at the wrong building. Until now, the developer's only brake has been logging in to the server and hunting for the process.

For self-hosted environments, Claude Managed Agents has a call that stops one work item, the unit of work that a worker claims from the queue. In Python:

```python
client.beta.environments.work.stop(work_id, environment_id=environment_id)
```

Over REST it is `POST /v1/environments/{id}/work/{work_id}/stop`, and on the command line `ant beta:environments:work stop`. Each form returns `work.state`.

The call belongs to the control plane, so it takes `x-api-key` with the `managed-agents-2026-04-01` beta header, not the environment key. It should be issued from somewhere other than the worker host: placing `ANTHROPIC_API_KEY` on that host would expose an organization-scoped credential to the agent's tool calls.